A developer's `.zshrc` prints a banner and appends a line to a local log file every time a shell starts. After updating Claude Code, she refused the first Bash command that Claude proposed in a session, yet a new line appeared in the log anyway.

A speed improvement in Claude Code 2.1.327 (November 17, 2026) explains this. To make a session's first Bash command faster, that release let shell start-up files run before the command is approved, and they may run even if the command is then refused.

Anyone whose start-up files have side effects can turn the early run off with an environment variable:

```bash
export CLAUDE_CODE_DISABLE_SHELL_HEAD_START=1
claude
```

The value `1` switches off this head start. Leaving the variable unset keeps the faster first command.